`output-300k-2026-03-24` is the beta header for extended output on the Message Batches API. With it, the cap on a batch request's `max_tokens` rises from 128,000 to 300,000. The Java and PHP SDKs spell that field `maxTokens`, and the C# and Go SDKs spell it `MaxTokens`. Two models gain nothing from the header: on Claude Opus 5.6 and Claude Sonnet 5.6, asking for more than 128,000 output tokens fails, and the error might stay hidden until the batch ends.